**`outputStyle` in Claude Code**

`outputStyle` selects an output style by name. An output style is a saved set of instructions that changes Claude's role, tone, and output format. The value is a string naming a built-in style, such as Explanatory or Learning, or a custom style you wrote yourself. The key can go in user, project, local, or managed settings. It is unset by default, which means Claude Code uses the default style.

```json
{
  "outputStyle": "Learning"
}
```